**Q: New to the Claude API here. How do I tell which workspace a request actually went to?**

Check the response headers. Claude API responses carry a header named `anthropic-workspace-id`, and its value names the workspace that the request resolved to. If you are unsure which workspace handled a call, read that header on the response you got back.

Anthropic noted this header in its August 11, 2026 changelog entry. The same entry announced Compliance API transcripts for Cowork and Claude Code sessions on users' machines, but Anthropic presented the `anthropic-workspace-id` header as a separate item from that beta.